An error from the beta Usage and Cost Analytics API on Claude Platform can trace back to who is calling and what the organization has. If teams aren't available to the organization, the dimension at fault is `rbac_group_id`. If the caller isn't using a parent organization's key, look for `organization_id` in the grouping or for its filter, named `organization_ids` (`organization_ids[]` in curl, `OrganizationIDs` in the Go SDK). Neither case falls back to `null` values.